Priya is adding Claude to a recipe-planning app and assumes there is a single "Claude" to call. A teammate asks whether their requests go to the fast one or the smart one, and she can't find where that choice is made.

Anthropic offers four Claude model tiers: Claude Fable, Claude Opus, Claude Sonnet and Claude Haiku. Each trades off intelligence, speed and cost differently. On the Claude API, Priya chooses the tier for each request with the `model` parameter. In Python, with `client` as her API client and `prompt` holding the user's text, the call looks like this:

```python
response = client.messages.create(
    model="claude-sonnet-5",
    max_tokens=300,
    messages=[{"role": "user", "content": prompt}],
)
```

That request goes to Claude Sonnet 5. Changing the value to `claude-haiku-4-5`, `claude-opus-5` or `claude-fable-5-1` sends the same prompt to Claude Haiku 4.5, Claude Opus 5 or Claude Fable 5.1.